Renuka edits solutions for a university problem-solving club and has just received a proof that everyone agrees is correct but nobody enjoys reading. She wants a checklist of what to look for. The math-olympiad skill in Anthropic's claude-plugins-official GitHub repository has one in its reference file `presentation_prompts.md`. That file describes a presentation pass, in which a fresh agent rewrites a proof after it has been verified, and it names seven anti-patterns the agent should flag and fix: discovery-order exposition, overkill constructions, proof by intimidation, unnecessary generality, orphan lemmas, unlabeled case splits and missing signposts. The agent is told the proof is already correct, so the list targets how the argument is told. Renuka can go through the draft once per item, from narrated false starts to computation with no stated goal.